**What are my options for the system prompt when I build an agent with the Claude Agent SDK?**

There are three starting points. The system prompt is the initial instruction set that defines Claude's behavior, capabilities and response style for the whole conversation, and you pick where it comes from with `systemPrompt` in TypeScript or `system_prompt` in Python.

- **Minimal default**: leave the option unset. You get tool-calling support, without the security and safety instructions of Claude Code's prompt.
- **`claude_code` preset**: the same prompt the Claude Code CLI uses, with tool usage, security and safety instructions. You can add your own text on the end with `append`.
- **Custom string**: a prompt you write yourself, and the SDK sends only what you provide.